**Who needs what access to set up Claude Code Review**

Code Review has Claude review pull requests in an organization's GitHub repositories. The reviews execute on Anthropic infrastructure, so setup involves no workflow files committed to the repositories. The work happens in an admin page on claude.ai and on GitHub's app install page, and it depends on three kinds of access that may belong to different people.

The first is authority in the Claude organization. Only an Owner, or a Claude Ship admin (someone holding the Claude Ship Admin permission), can turn Code Review on or change its settings. Both happen in **Organization settings > Claude Ship**, at `claude.ai/admin-settings/claude-ship#code-review`. The organization also has to qualify for Code Review, which is the first thing to check.

The second is authority in the GitHub organization. Installing the Claude GitHub App and linking it to the Claude organization takes an Owner of the GitHub organization. When that person is not the one running setup, they should install and link the app beforehand.

The third is access to each repository. The GitHub account connected to Claude needs write access to every repository it adds to Code Review.

Access of the first kind continues to matter after setup. On the same Claude Ship page, an Owner or Claude Ship admin picks the default review level, which governs how thorough reviews are across the Claude organization. They also set when reviews run, for a single repository or for a whole GitHub organization. Raising the level increases spend, and so does running reviews more often.